**Blocking an MCP server that the organization provides in Claude Code**

Leaving an organization-provided MCP server off the `allowedMcpServers` allowlist does not stop it in Claude Code, since such servers are never checked against that list. Locking the `mcp` surface with `strictPluginOnlyCustomization` does not stop it either. The way to block one is to add a matching entry to the `deniedMcpServers` denylist in user or managed settings. This behavior describes servers listed under the `managedMcpServers` managed setting, supported from v2.1.259.